A team that already runs an identity provider can have its workloads prove who they are to the Claude API using short-lived tokens from that provider. The identity token originates in the team's own system, and the team registers its issuer with Anthropic and writes a rule that matches the workload. This Claude Platform feature is called Workload Identity Federation, abbreviated WIF. SPIFFE implementations such as SPIRE, Okta service applications and self-managed Kubernetes clusters are examples of identity sources that work with it.